Consider two research assistants built on the Claude API with web tools dated `_20260209` or later. One only searches and relies on dynamic filtering, the automatic code-based filtering of search results on Claude 4.6 and later models; it declares nothing beyond the web tools. The other also charts the figures it finds, and visualization is the application's own need for running code, as data analysis and file processing would be. That second assistant adds the sandboxed `code_execution` tool, at version `code_execution_20260120` or later, since the API rejects older versions there.

```json
{ "type": "code_execution_20260120", "name": "code_execution" }
```